**Server-side fallback set to `"default"`**

`"default"` is a setting for server-side fallback in the Claude API, the feature that retries a refused request on another model. It selects default routing, which relies on a recommended model for the refusal's category. Some refusal categories have no recommended model. Default routing then has no model to send the request to, and the application receives the refusal, a 200 response with `stop_reason` set to `refusal`, even though fallback is configured.